**Can I just paste a path into the assistant message when Claude builds an HTML file during an eval case, or is there a proper place for it?**

There is a proper place: an `attachments` list on the trace turn that produced the file. A trace in `/claude-api hillclimb` is the verbatim conversation for one case and repetition, stored as a JSON list of turns.

```json
{"role":"assistant","content":"...","attachments":[{"kind":"html","ref":"v2/out/case_3.html"}]}
```

With that entry, the full report viewer shows the page below the turn. The entry is only a pointer, so your runner must also write the file to disk under the variant directory, `v2/` in this example, with `ref` relative to the flow root. The lite report won't render it.